A subtitle-translation queue at a small film distributor has retried the same Claude API request several times and keeps receiving this text:

```text
The workspace's customer-managed encryption key could not be reached. Try again shortly. If this continues, check that the key is available in your key management service, or contact Anthropic support.
```

That is `cmek_key_unreachable`, a 503 error on Claude Platform for workspaces with a customer-managed encryption key (CMEK). It means Anthropic couldn't reach the key. Retrying is the right first response, so the queue has behaved correctly so far. Now that the error persists, more retries alone are not enough. The developer opens the company's key management service and confirms that the key is available there, or else contacts Anthropic support.